`REMOTE HOST IDENTIFICATION HAS CHANGED` is a warning that the SSH check for the Claude Desktop older-servers change can produce, in Claude for Government and Claude Desktop on third-party (3P) organizations:

```bash
ssh -o "KexAlgorithms=-diffie-hellman-*,mlkem*,sntrup*" -o "HostKeyAlgorithms=-ssh-dss*,ssh-rsa*" -p 22 git.example.com
```

It has two possible meanings. It can appear after a host key is added to the server, and it can also mean that someone is intercepting the connection. If nobody recently added a host key to the server, don't remove or trust any keys, and contact your security team.